Getting started with contextual retrieval in the cloud depends on the provider, according to the Claude Cookbook's guide on the technique from September 13, 2024. On GCP, a developer creates a Cloud Run instance of their own and follows a pattern similar to the AWS version. On AWS, there is a Lambda function to begin from, found in `contextual-rag-lambda-function`.